**Adding and listing a tunnel's certificates in Go**

A tunnel's certificates live at /v1/tunnels/{tunnel_id}/certificates, where a POST adds one and a GET enumerates them. With anthropic-sdk-go, adding produces a single `*anthropic.BetaTunnelCertificate`, and enumerating produces a `*pagination.PageCursor[anthropic.BetaTunnelCertificate]`. Given the tunnel's ID, call `New` for the first job and `List` for the second, on the beta service `client.Beta.Tunnels.Certificates`.

```go
client.Beta.Tunnels.Certificates.New(ctx context.Context, tunnelID string, params anthropic.BetaTunnelCertificateNewParams) (*anthropic.BetaTunnelCertificate, error)
client.Beta.Tunnels.Certificates.List(ctx context.Context, tunnelID string, params anthropic.BetaTunnelCertificateListParams) (*pagination.PageCursor[anthropic.BetaTunnelCertificate], error)
```